**How the latest runner and worker treat `ask` (Claude Managed Agents)**

The session tool runner and the environment worker, the Claude SDK components that serve tools for Claude Managed Agents, hold a call in the latest SDK release when its `evaluated_permission` is `ask`. The hold lasts until your own code sends the call's `user.tool_confirmation`. That same release is needed for the types of the new custom tool permission fields. An older SDK can run every call, even a denied one.